**`search_company_news`: the shape of a Python tool**

`search_company_news`, from the agent-sdk-workshop guided demo, shows the code pattern for a tool in the Python Claude Agent SDK. A `@tool` decorator sits above an async function that takes `args: dict` and returns a `dict`:

```python
@tool(
    "search_company_news",
    "Search recent news coverage about...",
    {"company": str, "topic": str},
)
async def search_company_news(args: dict) -> dict:
    # your logic here: read a DB, call an API
    return {"content": [{"type": "text", "text": "..."}]}
```

The body can hold any logic. The returned dictionary has a `content` list containing a text item.